**Per-case side-channel recording**

Side-channel recording captures operational numbers, such as seconds per turn, cost per call and output tokens, during an eval of a Claude-powered app. It happens on every case, and it doesn't matter which method grades quality: programmatic check, pairwise judge, pointwise rubric or human spot-check. The metrics recorded are the ones that the app's owner picked. Each one appears as a separate column alongside the quality score and is not folded into that score.